Imagine that a project's cost code was switched halfway through a quarter and that the project had usage both before and after the switch. A report on that quarter from the Usage and Cost Analytics API on Claude Platform (beta header `analytics-usage-cost-2026-08-24`), grouped by project and by that tag, shows the project's ID on separate rows with different values. Adding a value or removing one inside the range produces the same pattern, since every value with usage or cost gets a row. The cause is an edit to the project tag during the range.